**Worked Example: Investigating a Stuck Order with the Pipe17 Connector**

Suppose an operations lead at a brand manages orders in Pipe17, an order management system for brands and third-party logistics providers (3PLs), and has added the Pipe17 connector from the Claude marketplace. One order has stopped moving.

**Step 1: Ask about the order.** The connector's listing suggests exactly this kind of question: why an order is stuck and which exceptions it has. The lead asks Claude both.

**Step 2: Know which lookups exist.** For orders, fulfillments and shipping, the listing names these tools:

- Orders: `get-order`, `get-orders`, `get-order-by-external-id`, `get-order-routing`
- Fulfillments: `get-fulfillment`, `get-fulfillments`, `get-fulfillments-by-order`
- Shipping: `get-shipments-by-order`, `get-shipping-request`

**Step 3: Widen the question.** If the cause is still unclear, the lead can try the listing's other suggested questions. These cover what inventory a SKU (stock keeping unit, a product's identifier) has at every location, how the routing rules are set up, and how a field maps between Pipe17 and a connected system.

**Step 4: Decide on an action.** The connector does more than read. Its listing says Claude can create sales orders, update or cancel orders, and record fulfillments, and the tools it names include `cancel-order`, `create-sales-order` and `fulfill-order`.

**Step 5: Confirm a cancellation.** Say the lead chooses to cancel. As the listing describes it, a cancellation begins with a summary of what will change, and Claude asks the lead to confirm before going ahead. The lead reads the summary and then gives or withholds that confirmation.